**Briefing: what a release of the `anthropic` Rust crate may change**

*Subject.* The `anthropic` crate is the Anthropic SDK for Rust, a client for the Claude API. These are the compatibility rules stated in CLAUDE.md, the contributor file of anthropics/anthropic-sdk-rust.

*Versioning.* The crate follows SemVer as Cargo defines it. Adding a field, a variant or a method does not count as breaking. Four things may change in a minor release, with a note in the changelog: beta items, defaults, retry rules and the minimum Rust version.

*Exposed dependencies.* Types from six outside crates appear in the public API: `http`, `http-body`, `bytes`, `serde`, `serde_json` and `futures-core`. A type from any other crate is visible only behind a Cargo feature.

*Traits that callers implement.* Such a trait may gain a method only if the method has a default body that is safe to fall back on. The reason is that existing wrappers do not forward the new method. A new transport capability goes through `send`.

*Automated checking and its gap.* In this repository, the `detect-breaking-changes` check compiles a use of every public item of the base, and that includes the hand-written items. It does not see what a function does. A changed default passes unnoticed, and so does an input that is newly rejected. Contributors have to call out both kinds of change themselves.